# Linked billing errors that concern the app's own organization

In linked billing, a beta part of Claude Platform OAuth, an app sends Claude API requests that a linked customer's Claude organization pays for. It is tempting to trace every billing refusal to the customer, but several depend on the organization that runs the app.

The clearest case is 429 `enforced_spend_limit_reached`. Your organization's usage tier has a monthly spend cap, and this error means that the cap was reached. The spend cap that a customer sets for your app is a different limit and didn't cause it, which leaves the customer with nothing to change. Paying for the request yourself doesn't get it through either. The two remedies are to request a higher monthly spend cap or to wait until the next month starts, measured in UTC.

A second case turns on how your organization pays. Anthropic can bill customers on your behalf only when it bills your organization directly. Otherwise the API returns 403 `permission_error` without an error code, and the fix is to bill customers from an organization that pays Anthropic directly.

Some organizations are limited by Anthropic to billing customers, which means they can't pay for requests themselves. Message Batches is closed to them, and an attempt to create a batch gets a 403 `permission_error`, also without a code.

Finally, 503 `overloaded_error` can reach a request that bills no customer, when the API can't read your organization's billing settings. On a customer-billed request, it means that the API couldn't confirm whether it can bill the customer, and nothing was served or billed. Retry with backoff, waiting no less than any `retry-after` header specifies.